Some leaks on a research preview MCP tunnel in Claude Enterprise involve no Beta token, Tunnels API key, cluster, host, or Owner's account. On a tunnel with a **Beta token** or the "Use connect tokens for this tunnel" banner, one question settles such a leak: does it match a compromise case? A match leads to the response for a compromised MCP tunnel. With no match, you go to the ordinary leaked token response, which begins with an Owner revoking the token.